**Decision guide: which creation tool in Zoom Whiteboard for Claude matches the job**

Zoom Whiteboard for Claude brings Zoom's whiteboard collaboration into Claude conversations, and five of its tools create whiteboards. The questions below match a need to a tool by the purpose stated in the tool's name.

**Is the whiteboard for brainstorming?** The plugin has a tool dedicated to that use, `create_a_whiteboard_for_brainstorming`.

**Is it meant to summarize a meeting?** Meeting summaries have their own tool, `create_a_whiteboard_for_meeting_summary`.

**Is the goal to analyze a strategy?** The matching tool is `create_a_whiteboard_for_strategy_analysis`. Brainstorming, meeting summaries and strategy analysis are the three uses that have purpose-specific creation tools.

**Is the starting point a script?** The plugin generates whiteboards from Mermaid scripts, and the creation tool whose name refers to a script is `create_a_whiteboard_by_script`.

**Does none of these apply?** The fifth tool, `create_a_whiteboard`, has a name that specifies neither a purpose nor a script. More generally, the plugin uses conversational context, the material in the conversation with Claude, to create whiteboards.

**Does the whiteboard already exist?** In that case the need may be for lookup and not creation. Zoom Whiteboard for Claude lists or retrieves existing whiteboards on demand, which is a capability separate from the five creation tools above.